**Reference card: models and platforms for Claude effort comparisons**

**What is being compared.** Effort is the Claude Platform control over how many tokens Claude spends on a response. An effort comparison, or sweep, submits the same prompt at each level and records tokens and time.

**How a level is requested (Python SDK, Messages API).**

```python
client.messages.create(
    model="claude-opus-5-6",
    max_tokens=16000,
    output_config={"effort": "high"},
    messages=[{"role": "user", "content": prompt}],
)
```

Here `client` is `anthropic.Anthropic()` and `prompt` is the text to send. The level is the `effort` key of `output_config`.

**Supported models by family.**

| Family | Model IDs |
| --- | --- |
| Fable | `claude-fable-5-2`, `claude-fable-5-1`, `claude-fable-5` |
| Mythos | `claude-mythos-5-2`, `claude-mythos-5-1`, `claude-mythos-5`, `claude-mythos-preview` |
| Opus | `claude-opus-5-6`, `claude-opus-5-5`, `claude-opus-5`, `claude-opus-4-8`, `claude-opus-4-7`, `claude-opus-4-6`, `claude-opus-4-5-20251101` |
| Sonnet | `claude-sonnet-5-6`, `claude-sonnet-5-5`, `claude-sonnet-5`, `claude-sonnet-4-6` |
| Haiku | `claude-haiku-5-5` |

Two cautions accompany this table. The set of available effort levels is not the same for every model listed. Calibration is also specific to each model, so results for a level on one model do not stand in for the same level on another.

**Platforms with stable status.**

- Claude API
- Amazon Bedrock
- Amazon Bedrock (bedrock-runtime)
- Claude Platform on AWS
- Claude Models on Google Cloud (Anthropic managed)
- Claude Models on Google Cloud (Google managed)
- Microsoft Foundry

**Data retention.** The feature is eligible for zero data retention (ZDR). Restrictions apply to Covered Models, so eligibility is not unconditional.